Turning local video on or off, starting audio, and muting or unmuting are all awaited calls in a Zoom Video SDK for Web app. For video, the app uses `await stream.startVideo()` and `await stream.stopVideo()`. For audio, it begins with `await stream.startAudio()` and then toggles with `await stream.muteAudio()` and `await stream.unmuteAudio()`. The `stream` in these calls is the SDK's media stream object, which is only available after `join()`:

```javascript
const stream = client.getMediaStream();
await stream.startAudio();
await stream.muteAudio();
```